**Q: I run several Claude Code sessions, and I'd like one of them to stop taking messages from the rest, or at least park them. Is there a setting?**

Use `crossSessionInbound`. It decides what a Claude Code session does with messages your other sessions send with the `SendMessage` tool or through the desktop app, and with messages posted to the session's inbox socket. It takes three values:

| Value | Effect |
| :- | :- |
| `accept` | Each message is delivered to Claude. |
| `hold` | You see a notice for each message, and it isn't delivered. Held messages are released if an `accept` later applies. |
| `refuse` | Each message is dropped without delivery. |

Choose `hold` to park messages, or `refuse` to discard them.